Before shipping a "get my workout history" export, a fitness app's mobile-backend developer wants to confirm that his storage can hand out either a full file or a slice of it.

His MCP server returns files to Claude as a connector through the experimental `io.modelcontextprotocol/files` extension, and curl can test a download without Claude. He calls the tool with a `tools/call` request, for a file of at least 300 bytes that doesn't repeat. The result lists a download target with the file's URL. He fetches that URL twice, once whole and once as a range:

```bash
curl --include 'URL'
curl --include --range 100-199 'URL'
```

If the URL is single-use, he gets a new one for the second fetch. Storage that serves parts responds with `200` to the first request, and then with `206` and the file's bytes 100 to 199 to the second.